**How to Grow a Claude Code Plugin Without Slowing It Down**

These steps follow the advice in `component-patterns.md`, a reference file of the plugin-structure skill in the plugin-dev plugin (GitHub repository anthropics/claude-plugins-official).

1. **Begin flat.** Put the commands in one directory and reorganize only when needed. Starting simple is the reference's first rule of organization.

2. **Think ahead about size.** Under scalability, the reference says to plan for growth by choosing a structure that scales.

3. **Reorganize early.** Refactor the layout before doing so becomes painful.

4. **Sort by function when you split.** Keep related components together, and do not mix unrelated functionality. Extra command directories are declared as custom paths in the plugin's manifest, `.claude-plugin/plugin.json`:

```json
{
  "commands": [
    "./commands",
    "./admin-commands",
    "./workflow-commands"
  ]
}
```

5. **Add custom paths sparingly.** For performance, the reference recommends minimizing them and using the default locations when possible.

6. **Stay shallow.** Deep directory nesting impacts discovery time. Discovery is the phase at Claude Code startup in which it reads each enabled plugin's manifest and looks for components in default and custom paths.

7. **Keep configurations small.** According to the reference, large configs slow loading.

8. **Write the layout down.** Explain the plugin's organization in its README.

Steps 4 and 5 have to be weighed together. A manifest like the one above separates commands by purpose, but it relies on custom paths, which the performance advice says to use only where the defaults will not do.